# Review comments: a Claude Code launch script that passes `--plugin-dir`

A teammate's script starts Claude Code in the terminal with a working copy of a plugin whose manifest name is `hello-plugin`:

```bash
claude --plugin-dir ./hello-plugin
```

**Comment 1: this overrides more than it appears to.** The team also installs `hello@example-marketplace`. The ids look unrelated, but Claude Code resolves conflicts by manifest name, and that plugin's manifest says `"name": "hello-plugin"` too. The local copy replaces it.

**Comment 2: `claude plugin list` is not a valid check.** The override of an installed marketplace plugin is silent, and the list keeps showing the marketplace row as enabled since it mirrors settings. To confirm which copy runs, add `--debug` and look under `~/.claude/debug/` for `Plugin "<name>" from --plugin-dir overrides installed version`. Plugins supplied through `--plugin-url` or `CLAUDE_CODE_PLUGIN_DIRS` replace the installed one in the same way. The exception is an id listed in managed settings `enabledPlugins`, which outranks them.

**Comment 3: skills-directory users will see an error row.** Anyone keeping a same-named plugin under `~/.claude/skills/` or `.claude/skills/` finds this on the `/plugin` **Errors** tab: `Not loaded — the name "<name>" is already taken by a session-only plugin (--plugin-dir / --plugin-url), which takes precedence`. Without the flag, the installed marketplace plugin would still win, and the `Not loaded` row would name it.

**Comment 4: offer an opt-out.** This entry in any settings file disables the session-only copy so that it shadows nothing:

```json
"enabledPlugins": {"hello-plugin@inline": false}
```